Before-and-after comparisons are needed for two of the success criteria used with Claude-based support ticket routing. One compares the number of tickets each agent resolves in a day or an hour, and the goal is a gain of 10–20 percent after the new system is implemented. The other compares the average amount spent to resolve a ticket. Benchmarks for it differ widely, but a cut of 10–15 percent is what many organizations seek. The first is agent productivity, and the second is cost per ticket.